**The perjury statement in a DMCA takedown notice**

A DMCA takedown notice asks an online service provider to remove material that allegedly infringes a copyright. The takedown skill in the ip-legal plugin of Anthropic's claude-for-legal repository drafts these notices in its send mode, invoked as `/ip-legal:takedown --send`. Step 5 of that mode is titled "Accuracy and agent authority".

The step starts from the statute. Under 17 U.S.C. §512(c)(3)(A)(vi), a notice must contain "a statement that the information in the notification is accurate, and under penalty of perjury, that the complaining party is authorized to act on behalf of the owner of an exclusive right that is allegedly infringed." The skill calls this the perjury statement.

Its reach is limited. On the skill's reading, the oath covers two things: the accuracy of the identification and the sender's authority. The fair-use determination itself falls outside it. A sender still carries risk on that point, because the skill notes that liability under §512(f), the provision on knowing material misrepresentations, reaches both.

Since authority is being sworn to, Claude is told to confirm the signer at this step: who is sending the notice, on whose behalf, and whether that person has authority to do so.

The draft then carries the statement in first-person form, adapted from the statutory text: "I swear, under penalty of perjury, that the information in this notification is accurate and that I am the copyright owner, or am authorized to act on behalf of the owner, of an exclusive right that is allegedly infringed."